Claude account deletion reaches into Claude Academy, Anthropic's learning site, where a person's identity is their Claude account. Deleting the account deletes its Academy data as well. Completion badges, the credentials earned by passing a course's quizzes, are part of that data, so any badge worth keeping should be saved first. Each badge on the Your learning page has a Download PDF option for saving a copy.